`egressIpRanges` is an array of CIDR strings in which an MCP server MAY publish the IP ranges its webhooks come from, under SEP-3415 (MCP Events extension, Final, created 2026-10-05). It sits on the server's Server Card, as a member of:

```
remotes[].extensionsInfo["io.modelcontextprotocol/events"].webhooks
```

That location depends on ext-server-card#55. A server with no Server Card SHOULD document its ranges out of band. Allowlisting by source IP is defence in depth and not the security boundary. Where a gateway cannot get stable ranges, as with serverless or dynamic NAT, it relies on HMAC alone, and that is sufficient.